# Worked example: a listing edit from read to live write

Suppose an operator asks a merchant agent hosted on Managed Agents to change a product listing. The agent's tools come from merchant-mcp-server in anthropics/commerce-agents, which stages a change first and applies it later.

**Reading.** `stage_listing_update` has two requirements: provenance, which the server records when certain reads are made, and a `get_listing` read. The agent therefore calls `get_listing`, which records provenance and the full-record read.

**Staging.** The agent calls `stage_listing_update`. Guardrails run here for the first time, when the backend stages the change through `ChangeLedger` in `merchant_agent.changes`. The ledger stamps the change with the operator. On the reference server, which acts for a single store and a single operator, that is the value of `MERCHANT_MCP_OPERATOR`, and the store is `MERCHANT_MCP_MERCHANT_ID`.

**Applying.** `apply_change` is the live write. It needs change provenance, which `get_pending_changes` records. Guardrails run a second time, in `check_apply_change` in `merchant_agent.gates`. The tool is set to `always_ask`, so the platform's approval prompt must be answered before the change goes live. If the edit is abandoned, `discard_change` is the write to use, and it also needs change provenance.

Other kinds of change use other staging tools, all under guardrails. `stage_price_update` and `stage_inventory_action` need provenance. `stage_promotion` needs provenance and is subject to a depth cap. `stage_campaign` needs provenance when it names a campaign. One more write, `save_memory`, is validated, filtered and set to `always_ask` like `apply_change`. The repository's `docs/safety.md` lists what the executor enforces.